Wen administers the tools for a mid-sized software company. A tester has asked to add a testing plugin to Claude, and before agreeing Wen wants to know which outside address it talks to when it works with the company's Qase projects.

For the Quality Supervisor plugin in the Claude marketplace, the answer appears under "What's included" on its listing. The plugin includes a connector named Qase, and that connector connects to `mcp.qase.io`. This matches the listing's description of the plugin as driven through the Qase MCP server, with Qase as the system of record. Wen records `mcp.qase.io` as the address in her notes on the request, next to the plugin's page at claude.com/marketplace/plugins/quality-supervisor.